# Storyboard: an afternoon with a greenhouse assistant

A grower chats with an app built on `claude-opus-5-6`, the Python SDK and the Claude API's code execution tool, which gives Claude a sandboxed container for running code.

**Scene 1.** "What's 20 °C in Fahrenheit? And why do tomato leaves curl?" A simple unit conversion and a factual question both get direct answers from `claude-opus-5-6`, without code.

**Scene 2.** The grower attaches sensor readings and asks for a trend chart. The app uploads the file, references it in the message, and includes the tool:

```python
file_object = client.files.upload(file=Path("readings.csv"))
content = [
    {"type": "text", "text": "Chart humidity by week and save it as trend.png"},
    {"type": "container_upload", "file_id": file_object.id},
]
tools = [{"type": "code_execution_20250825", "name": "code_execution"}]
```

Data analysis, file parsing and visualization all benefit from computation, so the model runs code.

**Scene 3.** The app takes the chart's `file_id` from the code execution tool result and saves the image through the Files API:

```python
file_metadata = client.files.retrieve_metadata(file_id)
file_content = client.files.download(file_id)
file_content.write_to_file(file_metadata.filename)
```

The first call yields the name, the second yields the content, and the third writes it locally.

**Scene 4.** "Work out a fertilizer dose compounded over 90 daily adjustments, to four decimals." Many steps and a precision-sensitive result make this non-trivial math, which `claude-opus-5-6` handles with code.

**Scene 5.** The developer wants Python variables from Scene 2 to survive until Scene 4. That takes three things at once: `code_execution_20260120` or later, programmatic tool calling (sandbox code calling the request's other tools), and requests that reuse the container. On Claude Haiku 4.5 the state would not persist, because programmatic tool calling isn't available there.